**A full CreateDeployment example, field by field**

CreateDeployment registers a recurring job in Claude Managed Agents (beta, header `managed-agents-2026-04-01`). In the body below, `name` labels the deployment, `agent` and `environment_id` are the required references, `async_tools` is enabled, `initial_events` holds the opening user message, and `schedule` gives the cron expression and time zone for firing sessions.

```json
{
  "name": "Weekly compliance scan",
  "agent": "agent_abc123",
  "environment_id": "env_abc123",
  "async_tools": { "type": "enabled" },
  "initial_events": [
    { "type": "user.message", "content": [{ "type": "text", "text": "Run the weekly compliance scan." }] }
  ],
  "schedule": { "type": "cron", "expression": "0 20 * * 5", "timezone": "America/New_York" }
}
```